**Spring.new and the Internal Tools Backlog**

Internal tools are the applications that a company builds for its own staff. Marketing needs dashboards, sales wants lead management systems, and operations requires workflow automation. Each request joins the development backlog, where it competes with dozens of other requests marked urgent, and work that should take days stretches into months. Most teams end up going without the tool or assembling a spreadsheet workaround. Amitay Gilboa, CEO of Spring.new, summed up the mismatch this way: "Business teams want their tool by end of day, then R&D tells them it takes three months."

Spring.new is a platform aimed at this backlog. Business teams describe the application they want in natural language prompts, and the platform builds it without requiring coding expertise from them. It runs on Claude, accessed through Google Cloud's Vertex AI. Anthropic's customer story on the company lists Spring.new as a small company in North America that uses the Claude Platform.

The company's starting observation was that AI models could already generate functional code, while the solutions then available still demanded technical expertise from the person using them. Gilboa explained the belief behind the product: "We believe that people who are not developers still have a lot to say about what tools they need. If we allow them to make their imaginations a reality, we can unlock so much potential for businesses."

Anthropic's customer story reports that, with Claude, Spring.new achieves 95-99% time savings on R&D projects and enables business users to build production-ready tools independently.